**What are the commands, in order, to remove self-hosted Claude Managed Agents from a Kubernetes cluster completely?**

Save any session files and keys you need, since both namespaces get deleted. Then stop the dispatcher and delete the sandboxes:

```bash
kubectl -n cma scale deployment/cma-dispatcher --replicas=0
kubectl -n cma delete sandboxwarmpools --all
kubectl -n cma delete sandboxclaims --all
```

On GKE, run `kubectl -n cma delete sandboxes --all` as well.

Next, repeat `kubectl -n cma get sandboxes,pods,pvc` until the sandboxes, their pods, and their volumes have disappeared. Any `cma-egress` pods will still be listed, which is expected at this stage. Finish by removing both charts and namespaces:

```bash
helm uninstall cma --namespace cma
helm uninstall cma-server --namespace cma-server
kubectl delete namespace cma cma-server
```